**I assumed a local MCP server would inherit the app's proxy, but ours isn't getting one from Claude Desktop on 3P. Did I misconfigure something?**

That is the expected behavior. Claude Desktop on 3P gives local (`stdio`) servers listed in `managedMcpServers` no proxy variables, even when a proxy is pinned with `egressProxyUrl` or `egressProxyPacUrl`. You supply the proxy in the server's own entry, in one of two ways: set `HTTPS_PROXY` in the entry's `env`, or have the entry's `envHelper` script print it. When you configure the server in the admin console, use the **Environment helper script** field. Remote managed MCP servers work differently, because the app makes those connections itself through its own proxy.